**Deploying on Amazon Bedrock in AWS GovCloud. Resumable Messages OK there?**

No, the Resumable Messages beta (header `resumption-2026-10-08`) isn't available in AWS GovCloud, either on Amazon Bedrock or on Amazon Bedrock's `bedrock-runtime`. Outside GovCloud, Bedrock offers it in beta, with one further restriction on `bedrock-runtime`: calls must go through InvokeModel, because Converse isn't supported.

The feature is also in beta on these platforms:

- Claude API
- Claude Platform on AWS
- Microsoft Foundry
- Claude Models on Google Cloud (Anthropic managed)
- Claude Models on Google Cloud (Google managed)